The typical flow of "Virtual Agent Campaign Web and Mobile Wrapper", a use case in the partner-built Zoom plugin for Claude, opens with two steps on the web. Step one is to configure campaign targeting and publish the bot flow. Step two is to validate web behavior using campaign controls and event listeners. Embedding the Zoom Virtual Agent campaign in Android or iOS WebView containers comes only after these two steps in the six-step sequence.